Copying a working block of C# and swapping the class name left a furniture workshop's cut-list app with a build error on the line that identifies the call. The app sends its agent two kinds of reply: permission decisions and the output of its own lumber-pricing function. In the SDK for Claude Managed Agents (beta), those two types point at the call through differently named properties. A confirmation uses `ToolUseID` and carries `Result`, either `"allow"` or `"deny"`. A result for a custom tool, meaning one that the client runs itself, uses `CustomToolUseID` and carries `Content` and `IsError`.

```csharp
var decision = new BetaManagedAgentsUserToolConfirmationEventParams
{
    ToolUseID = call.ID,
    Result = "deny",
};

var output = new BetaManagedAgentsUserCustomToolResultEventParams
{
    CustomToolUseID = call.ID,
    Content = [new BetaManagedAgentsTextBlock { Text = "Oak board in stock" }],
    IsError = false,
};
```

Both types come from `Anthropic.Models.Beta.Sessions.Events`, and `call` is the tool call event being answered.